The above-grid extension is a Claude model tier held outside the grid of tiers and effort levels in an eval-driven cost walk. Its low-effort cell is probed before stopping when two conditions hold: the top row's low-effort cell failed the quality floor, and that row's passing cells price near the extension tier. This extension trigger is the walk's only upward move. It is also the only way to recover a tier that the cost-plausibility screen, which decides what belongs in the grid, wrongly excluded. Project its cost from an effort-matched token profile.